Long runs keep dying for an engineer tuning a legal-research summarizer with `/claude-api hillclimb`, the loop that repeatedly changes an app and re-runs a fixed eval. His eval needs about ninety minutes. It was started in the background, and it stopped roughly half an hour in with most cases unfinished.

The likely cause is a missing time limit. A `Bash` command launched with `run_in_background: true` and no `timeout` may be stopped after 30 minutes. A long eval run needs an explicit `timeout` that covers the whole run, and that value is normally at most 7200000 ms, which is two hours. For his ninety-minute eval, the background `Bash` call can set `timeout` to 7200000. If the runner is still stopped at that limit, launching the same command again resumes the run.